**Rechecking Android and iOS setup after a Zoom wrapper upgrade**

Permissions, min/target SDK, and pod/gradle notes are the setup requirements to validate again when upgrading the Zoom Meeting SDK React Native wrapper. The check covers both Android and iOS, and the requirements are to be taken from the docs. This re-validation is step 5, which ends the upgrade checklist in the "Version Drift Guidance" document of the Zoom plugin, a partner-built Claude plugin for Zoom integrations in Anthropic's knowledge-work-plugins GitHub repository.